Teaching the Description-Discernment loop, as framed by the Teaching AI Fluency course on Claude Academy, means helping students move beyond automation to genuine augmentation. The loop itself is the practice of turning commands into conversations that build shared context with an AI. For the instructor, the aim is that students do not stop at automation in their work with AI and reach augmentation.